**Decision guide: matching a task to a skill in the Meta VR plugin**

The Meta VR plugin in the Claude marketplace divides Meta VR and Horizon OS development among several agent skills. These questions point to four of them, following the uses that the plugin's listing gives.

**Is the starting point a mobile Android app?** Choose `hz-android-2d-porting`. It is meant for adapting such an app for Meta VR, and it guides the port of existing Android 2D apps to Meta VR and Horizon OS through input adaptation, panel layout and design requirements.

**Is there already a Meta VR app that needs a newer SDK, or one that shows deprecated API warnings?** Both cases belong to `hz-api-upgrade`. This skill upgrades Meta VR apps to newer Horizon OS SDK versions. Its material consists of migration guides, deprecated API replacements and a changelog.

**Will the app be web-based and aimed at Quest Browser?** The fit is `hz-iwsdk-webxr`, which is intended for creating web-based VR/MR apps for that browser. It builds WebXR experiences for Meta VR and Horizon OS with the Immersive Web SDK, abbreviated IWSDK, and covers ECS architecture, integration with Three.js and spatial UI.

**Is the job to build the app's interface from components?** Use `hz-metavrx-ui-set`. It builds app UI for Meta VR and Horizon OS with the MetaVrx UI Set, a design system and component library for Jetpack Compose. UiSetTheme, buttons, cards, controls, dialogs, dropdowns and inputs are among the things it covers.